**Can Claude show who the main players in a research field are, using OpenAlex?**

It can with the research-landscape skill, which is part of the OpenAlex plugin in the Claude marketplace. The skill uses OpenAlex, an index of scholarly research, to map who works on a research topic. Its map covers the leading authors, institutions, countries, journals and funders, and it also shows how output has grown. A typical trigger is a user asking who publishes most on something. The plugin handles finding individual papers with a separate skill, literature-search, while research-landscape deals with the people, organizations and venues behind a topic.